An e-commerce analytics startup schedules a nightly sales report with Claude Managed Agents. One morning the report is missing. The developer realizes she never asked to be told about failed runs, so she adds that notification in the Console and waits for last night's failure to show up. It never does.

A Managed Agents webhook event reaches only the endpoints subscribed to its type at the moment it is emitted. Since nothing was subscribed to `deployment_run.failed` overnight, that event will never be delivered, and subscribing afterwards does not backfill it.

The new subscription covers future failures only. For last night, she can fetch the deployment run and read `error.type` and `error.message`. Before launching a feature, she should list the `data.type` values it will rely on and subscribe to each one under Manage -> Webhooks in the Console, ahead of the first time it could fire.